Fatima, a systems administrator, saved a new bot token to a settings file. She also remembers exporting an older token in her shell, and she wonders which of the two will be used.

In the Telegram plugin for Claude Code, the shell value takes precedence. The token, which BotFather issues when a Telegram bot is created, can be supplied in three ways. The first is a command in the Claude Code session:

```
/telegram:configure 123456789:AAHfiqksKZ8...
```

That command writes `TELEGRAM_BOT_TOKEN=...` to `~/.claude/channels/telegram/.env`. The second way is to write that file by hand. The third is to set `TELEGRAM_BOT_TOKEN` in the shell environment. Because the shell wins over the file, Fatima's older exported token is the one in effect until she removes or updates it in her shell.